**The `validate-store` command**

`cma-server validate-store` checks the secret manager setup of a self-hosted Claude Managed Agents server. It creates a test secret under the reserved name prefix, reads it, and deletes it, all without starting the server. A passing run ends with a line that says `pass` and exits with code `0`. Run it before the first start and after any policy change. With Azure Key Vault, run it against your key vault before you rely on that vault.

```bash
./cma-server validate-store -config /etc/cma-server/config.yaml
```